**Q: How do I mark an MCP tool so clients know that calling it twice with identical arguments does nothing more than calling it once?**

Use `idempotentHint: true` in the tool's `annotations` object. The Model Context Protocol (MCP) specification, version 2026-07-28, defines this `ToolAnnotations` property to mean that calling the tool repeatedly with the same arguments has no additional effect on its environment.

```json
"annotations": {
  "readOnlyHint": false,
  "idempotentHint": true
}
```

If you omit the property, it defaults to `false`, so the tool is not described as idempotent. It also has meaning only when `readOnlyHint == false`; on a tool marked read-only (one that does not modify its environment), it says nothing. Client authors should remember that this is an unguaranteed hint and should never decide how to use a tool based on annotations from an untrusted server.